**An agent's turn goes on without its MCP server's tools**

If an agent in Claude Managed Agents proceeds through a turn without the tools of an MCP server that it reaches through a `wag` credential (workload authorization grant, beta), authorization may have failed at connection time. An unavailable token endpoint is reported with the type `mcp_connection_failed_error`. A refused grant, the JWT that Anthropic signs for the agent, or a refused access token is reported as `mcp_authentication_failed_error`. Both types arrive in a `session.error` event among the session's events.